Denise's logistics agent runs on the Claude API with `claude-sonnet-5`. She gave it a function for shipment status, yet it often answers tracking questions without using that function, and sometimes calls it at the wrong moment. Her declaration describes the function as "Gets data."

That line is the likely cause. In Claude API tool use, a tool is a function the developer exposes with a `name`, a `description` and an `input_schema`, and the `description` is what Claude reads to decide whether to call the tool. Vague descriptions are the number one reason agents misfire or fail to use the tools available to them. The fix is to be specific about what the tool does and returns:

```json
"description": "Look up a shipment by its tracking number. Returns the current delivery status."
```

With wording like this, a question about where a parcel is can be matched to the tool.